**Q: All our connector calls show up in Cowork monitoring as `mcp_tool`. How am I supposed to tell which connector or tool ran?**

Read `tool_parameters`, not `tool_name`. In Cowork's `tool_result` OpenTelemetry event, a tool that comes from an MCP server, connectors included, is recorded in `tool_name` as the literal `mcp_tool`. The exception is an MCP tool that replaces a built-in tool such as `Bash` and takes its name. The real names are `mcp_server_name` and `mcp_tool_name`, found inside `tool_parameters`, which is a JSON string you need to parse. If your content capture settings don't include `toolDetails`, `tool_parameters` can be absent, and both names go with it. Monitoring is available on Team and Enterprise plans.